A team lead preparing for multiplayer AI, where agents work with people as part of a human-agent team, may want to know how a multiplayer agent's capabilities differ from a traditional chatbot's. Drawing that distinction is a stated learning outcome on Claude Academy, and no technical background is needed to study it. The course that teaches it is "Building Effective Human Agent Teams (Beta)".